**Cutting the noise from a Claude Code conversation**

When the full stream of tool output is more than you want to read in Claude Code's fullscreen rendering (a research preview), the view can be trimmed down to your most recent prompt, Claude's final response, and a single summary line for the tool calls that includes diffstats for edits. The command that does this is `/focus`. Later sessions keep the quieter view, because the choice is remembered; entering the same command again disables it.